**Q: What is `templates/drift-analysis.md` in the Claude for Financial Advisors repo?**

It is the report template for a household "Portfolio Drift Analysis", used by the portfolio-rebalance-review skill in Anthropic's Claude for Financial Advisors plugin (GitHub repository `anthropics/claude-for-financial-advisors`). Its full path is `skills/portfolio-rebalance-review/templates/drift-analysis.md`.

The header carries a prepared date, the advisor and a scope. Scope takes one of two forms: "analysis only, per advisor request", or full rebalance prep, in which case the draft rebalance plan, model mapping and rationale memo follow below. The advisor's name is filled in only as the advisor gave it; if none was given, the bracket stays in place for the advisor to complete.